Rehearsing a talk for visiting school groups, a museum educator realizes her deck opens on definitions. The children will care more about mountains and earthquakes. Claude built the nine slides from a textbook spread, and she dreads dragging them around and patching the gaps herself.

She can ask Claude Opus 5.5 for the reorder as a follow-up in the same Claude Cowork conversation. When slides need to lead with a different idea, Claude rebuilds the deck with the new emphasis, and the file output stays complete on the rebuild. Her prompt says what comes first, what comes second and how long the deck should be:

```
Rebuild the slide deck so it opens with the surface results (mountains, trenches, earthquakes) and gets to boundary types second. Keep it to 9 slides.
```